**I thought that once developers sign in to the Claude apps gateway, all telemetry has to pass through it. Can sessions really send straight to our collector?**

They can, on Claude Code v2.1.265 or later on each developer's machine. Earlier clients export through the gateway's relay.

For sessions signed in through `/login`, set `OTEL_EXPORTER_OTLP_ENDPOINT` in the `env` block of a gateway managed policy. Give it the collector's `https://` base URL, such as `https://otel-collector.example.com:4318`. Claude Code appends `/v1/metrics`, `/v1/logs`, or `/v1/traces` to that URL and exports each signal there over OTLP/HTTP. It checks the endpoint before exporting directly, and a signal whose check fails stays on the relay.